**I keep a lot of video footage and heard there's a Claude plugin called TwelveLabs for working with it. Is that right, and what does it actually do?**

Yes, that's right. TwelveLabs is a plugin listed in the Claude plugin marketplace, where it carries the "Anthropic verified" label. The listing describes it as a "TwelveLabs video AI integration" and names three things you can do with it: index videos, search them, and analyze them. That work is done using TwelveLabs' multimodal AI platform, which the plugin integrates with Claude. You can find the TwelveLabs listing at https://claude.com/marketplace/plugins/twelvelabs.